An error handler that crashes while inspecting an error hides the original failure. Python code for message threads (beta, server-stored conversations on the Claude Messages API) avoids that by assuming little about the body of a caught `anthropic.APIStatusError`: it might be something other than a dict, and it might lack the `error` or `details` level. Substituting an empty dict at each step still reaches the value that identifies the failure, `error.details.error_code`.

```python
def error_code(e: anthropic.APIStatusError) -> object:
    body = e.body if isinstance(e.body, dict) else {}
    error = body.get("error") or {}
    details = error.get("details") or {}
    return details.get("error_code")
```